A new data engineer joins a company whose Claude traffic goes through a proxy in front of Amazon Bedrock. She would like to sign in to Claude Code with the company login she already uses for other work tools, and she asks a colleague whether that is possible.

It is, if the company is an organization in Anthropic's Enterprise Admin Console and an admin has done one step first. Claude Code 2.1.336 added identity provider sign-in for an Amazon Bedrock proxy in Enterprise Admin Console organizations. An admin must first register the `/gateway-sign-in/callback` address. Once that address is registered, she starts the sign-in from inside Claude Code with this command:

```
/login
```

If the admin has not yet registered the callback address, that is the step she should ask for before trying.